New hires at a marketing agency spend part of their first morning signing in to each outside tool that Claude connects to. The operations lead, Tomás, would like the company's identity provider to do that for them. The agency is on a Claude Enterprise plan, so the setting he needs is the "How members connect" dropdown on a custom role's Connectors tab, found under Organization settings > Roles.

It offers three options. With "Individually," members sign in to each connector with their own account. With "Managed authorization (beta)," members connect automatically through the organization's identity provider without signing in themselves. "Set per connector" lets him choose Individually or Managed authorization separately for each connector instead of applying one setting to all of them. Tomás picks Managed authorization for the new hires' role, keeping in mind that it is in beta.